**`lifecycle` as the retirement signal in the Claude API Models response**

The `lifecycle` field on each model returned by the Claude API's `GET /v1/models` endpoint takes one of three values: `active`, `deprecated` or `retired`. This field tells a client whether retirement has happened. The separate `retires_at` field only gives the scheduled retirement date. When a model's `lifecycle` is `deprecated` and its `retires_at` date has already passed, the retirement is overdue and has not occurred. A `deprecated` model remains callable for organizations with existing access, while inference requests that name a `retired` model fail.